The memory store in Shahboz Ibragimov's Nakama fleet on Claude Managed Agents is a shared knowledge base that every agent reads and writes. The agents compare the drafts they wrote with the emails he sent and save each difference as a note on how he would phrase it. They also keep new information found in internal docs and official websites. Ibragimov, who works on Anthropic's Japan team, wrote in October 2026: "I fix a phrasing once in Henji's drafts, and Sabaki and Nokori stop making the same mistake." Henji, Sabaki and Nokori are three of the fleet's agents.